**Does Claude on Amazon Bedrock ever use the Messages API and SSE?**

*I always understood that Bedrock means `InvokeModel` and AWS's own stream format, full stop. A coworker says she streams SSE from Bedrock. Who's right?*

Your coworker can be right, because it depends on the endpoint. What you describe is Amazon Bedrock's `bedrock-runtime` endpoint, which exposes Claude through the `InvokeModel` and `Converse` APIs with AWS event-stream encoding. There is also the `bedrock-mantle` endpoint, known as Claude in Amazon Bedrock. It uses the Messages API at the path `/anthropic/v1/messages` and streams with SSE (server-sent events). For models available on `bedrock-mantle`, you work with the Messages API and SSE. Code written for `bedrock-runtime` deals with AWS event streams.